A podcast editor keeps a short note on every tool he adds to Claude, recording what comes with it and which outside site it talks to. He is about to add a plugin that splits songs into their parts and needs to fill in those two lines.

For Vocal Remover, the MegaScenes plugin in the Claude marketplace, the "What's included" list has two entries. One is Megascenes Vocal Remover, which connects to megascenes.com. The other is a component named `vocal-remover`, described as being for requests such as removing the vocals from a song or splitting it into stems, meaning the separate parts of a recording. The editor's note would therefore record two components and the site megascenes.com. The songs that the plugin splits come from the user's MegaScenes library.